**MCP Registry authentication**

Authentication to the official MCP (Model Context Protocol) Registry is a required step before any server can be published there. The registry supports more than one method, and the method a publisher picks fixes the namespace that the server's name in `server.json` must use. GitHub-based authentication leads to names under `io.github.username/*` or `io.github.orgname/*`, while domain-based authentication leads to names built on the reverse-DNS form of a domain. The MCP Registry is currently in preview, and breaking changes or data resets may occur before general availability.